**Hold: two conditions to start, three events to stop**

A hold, in Claude API async tools (on supporting models), means leaving Claude's call to the `wait` tool unanswered for a while. Start one only if an async call is running and the response calls no other tool. A server tool call or an MCP connector call with no result counts as another tool. Stop at whichever comes first: a running call has a result to send, the user sends a message, or the time limit passes.